**Keeping a plugin's API token out of `settings.json`**

Ordinary values that users give a Claude Code plugin are saved in their `settings.json`. An API token can be handled differently: hidden while it is typed and placed in Claude Code's credential store. The plugin author gets this treatment by marking the `userConfig` entry in `plugin.json` with `"sensitive": true`.

```json
{"userConfig": {"api_token": {"type": "string", "title": "API token", "description": "API authentication token", "sensitive": true}}}
```